**No summary text while Claude Opus 5.6 reasons**

Suppose your interface displays streamed summaries of the model's reasoning, and after migrating to Claude Opus 5.6 no summary shows until the reasoning is over. That timing is expected, because Claude Opus 5.6 sends each thinking summary only after its reasoning finishes. Clients that wait for text, and setups that use LiteLLM, need a longer timeout. To keep users informed, show progress another way, or replace the summaries with the beta feature called thinking titles.